Helm chart 2 is an earlier version of MCP tunnels in Claude Enterprise, dating from the research preview. Two traits of its images mark it: the proxy runs from `mcp-proxy`, and there is no tunnel client image at all. When the tunnel's page in **Organization settings > Tunnels** shows the banner "This is a beta tunnel", which covers chart 2 or earlier and the research preview's Docker Compose file, the tunnel can't be upgraded in place and has to be replaced.